**Q: I'm brand new to this. I already have a Google account and would like to use it to get into the Claude Console. Can you walk me through it?**

Yes, the Claude Console accepts Google account credentials. Go to the Console and follow these steps:

1. Click "Continue with Google."
2. In the modal (a pop-up window) that opens, enter your Google email address and password.
3. Click "Next."

After you click "Next," you are authenticated into your Console account. The password you type in that modal is your Google password, since a Console account can't have a dedicated password of its own at this time. If you would rather not involve Google, the other choice on the login screen is "Continue with email."